**Quick one: what exact strings turn on token-threshold compaction in the Claude Messages API? I keep mistyping them.**

There are two strings, and they're formatted differently. The edit type is `compact_20260112`, with an underscore and the date run together. It goes in the request body as an entry in the `context_management.edits` list. The beta header is `compact-2026-01-12`, with hyphens throughout, and it's needed because threshold compaction is a beta feature.

The body fragment looks like this:

```json
"context_management": {"edits": [{"type": "compact_20260112"}]}
```

In the Python SDK, the header is passed as `betas=["compact-2026-01-12"]` on `client.beta.messages.create`. With both in place, the API summarizes older context automatically once the conversation's input tokens reach the threshold.